**Q: In srt, what stops an allowed hostname from resolving to localhost and letting a sandboxed process reach my own machine?**

Anthropic Sandbox Runtime (srt) has a resolved-address check for this. Before it dials a connection directly, it compares the address that an allowed hostname resolves to against a denied set. As a result, a permitted name cannot be pointed at loopback, at link-local addresses, at the host's own addresses, or at an IP you listed in `deniedDomains`.

The check applies to direct dials. When a connection leaves through `parentProxy` or `mitmProxy`, srt relies on that proxy hop to perform the equivalent check, so the protection on those connections depends on the proxy you route them through.